**Q: Want to script Claude Code and use the Agent SDK. Can I do that from Desktop or the VS Code extension?**

No. Both scripting and the Agent SDK are limited to the Claude Code CLI. Desktop and the IDE extensions give up some CLI-only features in exchange for visual review and closer integration with your editor.

The CLI is the most complete Claude Code surface for terminal-native work, and it's the one to pick for terminal workflows, scripts, and remote servers. It carries the full feature set, the Agent SDK, and support for third-party providers. Computer use, which lets Claude open apps and control your screen, is available in the CLI too, provided you're on macOS and have a supported plan.